**The recreate chain for a Compose tunnel, part by part**

The recreate chain for a Claude Enterprise MCP tunnel on Docker Compose runs in the install's deployment directory:

```bash
docker compose stop tunnel-client &&
  docker compose up -d --force-recreate mcp-proxy tunnel-client &&
  sleep 5 && docker compose logs mcp-proxy
```

It stops the tunnel client, creates the proxy and tunnel client containers again together, waits five seconds and prints the proxy's log. Both containers are included because a restart limited to the proxy can cut open calls.